**Download first, then encode**

Sometimes the PDF lives online but the request to Claude has to carry it as base64, as on Amazon Bedrock, where only base64 sources work. A Python program can fetch the bytes and encode them in one expression, producing a string for the `data` field of a `document` block's `base64` source:

```python
import base64
import httpx2

pdf_url = "https://assets.anthropic.com/m/1cd9d098ac3e6467/original/Claude-3-Model-Card-October-Addendum.pdf"
pdf_data = base64.standard_b64encode(
    httpx2.get(pdf_url, follow_redirects=True).content
).decode("utf-8")
```

For a local file, swap the download for `f.read()` inside `with open("document.pdf", "rb") as f:`. Either way, `base64.standard_b64encode` followed by `.decode("utf-8")` does the conversion.